Card declines jump on a shop's dashboard shortly after a release goes out, and Noor, who is on call, is inclined to blame the release. What should she look at first?

The fictional web-shop example in Anthropic's On-Call Kit carries a lesson for this moment: "check the upstream processor's status feed *before* correlating with deploys". The reason is that a deploy can coincide with a decline spike without causing it.

The example arrived at the rule during Phase 3, Validate, when 8 held-out incidents were replayed. Its single failed replay was a decline spike misattributed to a deploy that was coincidental. The instruction was proposed as a diff to `card-declines.md`, the reference for that failure class, and applied. For Noor, following it means opening the payment processor's status feed first and examining the release afterwards.